Some of a logistics company's Claude Managed Agents deployments point to a document on the web, and others embed it or use an earlier upload. A systems analyst wants a complete list of the ways a document can be supplied before she writes a report on them. The Anthropic Terraform provider's `anthropic_beta_deployments` data source shows four.

The attribute `items.initial_events.user_message.content.document.source`, the source of the document data, has the nested variants `base64`, `file`, `text` and `url`. They correspond to Base64-encoded document data with a MIME type, the ID of a previously uploaded file, plain text content, and the URL of a document to fetch. All four are read-only and sit in the user message of `initial_events`, the events sent to each session immediately after creation. Her report should check each variant.